**Private Teams channels and the Microsoft 365 connector**

Claude's Microsoft 365 connector mirrors the permissions you have in Microsoft 365, and private Teams channels follow that rule. Claude can search a private channel when you are a member of it and can see it yourself. A private channel you don't belong to is out of Claude's reach. Teams access of any kind needs a work or school account, since personal Microsoft accounts don't include Teams.